Claude in Chrome, the extension that lets Claude work in a user's own Chrome browser, stays the default for web tasks in Claude Cowork for anyone who already uses it. The built-in browser in Claude Desktop is what Claude uses for people who don't have the extension or who are new to browser use in Cowork, once the built-in browser is available to them. Either default can be switched under Settings > Cowork in the desktop app.